"Meeting Details with Event Subscription", a guide in the partner-built Zoom plugin for Claude, points readers to three related use cases. Recording & Transcription (`recording-transcription.md`) covers downloading recordings after a meeting ends. Meeting Automation (`meeting-automation.md`) covers creating and managing meetings programmatically. Real-Time Media Streams (`real-time-media-streams.md`) covers accessing live audio/video during a meeting.